A security engineer notices two new pauses in Claude Code. Claude now asks before starting the security review command, and a skill that runs git stops in her worktree, which was checked out from a bare repository.

Both are intended changes in Claude Code 2.1.323. The release changed `/security-review` to ask before Claude runs it. It also changed skills' inline git commands to stop in bare-repository worktrees and similar folders until the user allows them. These pauses apply outside auto mode and bypass mode. In her ordinary session, she approves `/security-review` when asked, and she allows the skill's inline git commands so that they can proceed in that worktree.